Dmitri's MCP server for a property-management product has long offered a tool that returns lease-drafting instructions. He has just repackaged the same instructions in a newer form and is about to delete the old tool as a duplicate.

The newer form is a skill, served with Skills over MCP through the MCP Skills extension, and the old tool should stay. Some Claude chats and some Claude Code setups can't load skills from an MCP server; most chats with **Auto** selected in the model picker are one example. Those chats and setups can still get the server's tool list, so the tool remains their way to do the job.

When a tool does the same job as a skill, Dmitri keeps it in `tools/list`. His server also accepts calls to that tool even when a request declares the Skills extension, rather than rejecting them.